Anders administers Microsoft 365 for a hospital supplier whose policy forbids consenting to third-party apps. The sales team wants Claude in Outlook, which needs Microsoft Graph access to mail and calendar, and he cannot approve Anthropic's app.

The Claude Outlook add-in manifest, built with the claude-for-msft-365-install plugin, accepts a `graph_client_id` key for this case. Its value is the client ID of the organization's own single-tenant Entra app. That app needs these delegated permissions, with admin consent granted: Mail.ReadWrite, Calendars.Read, People.Read, User.Read and offline_access. Anders registers the app and passes its ID when he builds the manifest:

```bash
node "${CLAUDE_PLUGIN_ROOT}/scripts/build-manifest.mjs" outlook manifest-outlook.xml \
  <provider keys> graph_client_id=<your-app-guid>
```

An organization without such a policy leaves `graph_client_id` unset, and the add-in then uses Anthropic's multi-tenant app.